**The reminder pattern for quiet agents, in two steps**

The pattern titled "Reminding a quiet agent to send progress updates" draws more progress updates from Claude, meaning the short notes written between tool calls (beta, Claude API). It has two parts:

1. Count the silent tool-calling steps, the ones that bring no update.
2. Send a turn-scoped system message that asks Claude for an update.

It suits supported models, for example Claude Sonnet 5.5 or Claude Fable 5.2, in the conditions where they write fewer notes: higher effort and long chains of tool calls. The alternative is to ask for updates in the system prompt.